**What stays constant when archiving a session thread on three platforms**

Moving a request that archives a Managed Agents session thread (beta) from the Claude API to Claude Platform on AWS, or to Google Cloud (Anthropic managed), changes the URL and the credentials. Two header lines carry over as they are. The value `managed-agents-2026-04-01` is sent in `anthropic-beta`, and the value `2026-10-21` is sent in `anthropic-version`. All three Archive Session Thread example requests include both.